**Claude Code Base Action**

The Claude Code Base Action, referenced in workflows as `anthropics/claude-code-base-action`, is a GitHub Action that runs Claude Code within GitHub Actions workflows. Its purpose is to serve as a foundation on which any custom workflow can be built on top of Claude Code. Its documentation is the file `base-action/README.md` in the anthropics/claude-code-action repository on GitHub.